One in three pull requests receiving human comments is the industry standard for code review, as Anthropic's customer case study on Graphite puts it. Measured against that benchmark, the case study reported an AI reviewer providing actionable feedback on one in five pull requests and said it was nearing the standard. The reviewer in question was Graphite's, which is powered by Claude.